**Requiring claude.ai organization sign-in from developers who use an API key in Claude Desktop**

Some developers may still be running Code tab sessions on an existing Claude API key or Claude Console account even though Claude Code's managed settings contain both login keys, `forceLoginMethod` and `forceLoginOrgUUID`. Those settings alone don't end that access. Claude Desktop drops the key or account at its next launch once the app's own device policy names your claude.ai organization, except where that policy selects the Claude API. On Windows the policy goes in `HKLM`, and the key to add to it is `forceLoginOrgUUID`, supported from v1.2581.0.